Two problems turn up in the test report for a ski resort's Claude-powered concierge bot. One version of the bot shows nothing at all. Another shows scores, but the developer cannot open any conversation to see why the bot recommended a closed lift.

Each symptom points to a different missing file in the variant directories that the claude-api skill's eval report reads. A variant is one tested version of the app, and every variant needs both of these:

| Missing file | Effect in the report |
|---|---|
| `results.jsonl` | No data for that variant |
| `traces/<id>_rep<k>.json` | No click-through to transcripts |

The first version lacks `results.jsonl`, which carries per-case scores, perf and tags. The second lacks its trace files, so the bot's behaviour on each case can't be audited. The fix is to have the eval runner write both outputs for every variant, `baseline` included.